**Q:** How does the math-olympiad plugin decide which parts of a finished proof to delete?

**A:** The "what to cut" step of its Presentation Pass Prompt targets steps that verify without illuminating. That prompt, part of the math-olympiad plugin in Anthropic's claude-plugins-official repository, goes to a fresh subagent that rewrites an already verified proof. It describes discovery as leaving "a debris field": sanity checks, dead ends that were backed out of, and remarks like "note that X (we won't use this)". The subagent is told to delete them. The test for anything else is stated in one sentence: "If a paragraph can be removed and the proof still compiles in the reader's head, remove it."